**Local security policy is the wrong place for the fix**

*To clear the "Windows security policy is blocking Claude's workspace" banner in Claude Desktop, I'll just grant the right in each PC's local security policy. Good enough?*

That change won't last, because Group Policy overwrites a change made in a device's local security policy. Edit the policy that sets the right instead.

Claude Desktop's virtual machine on Windows runs under an account in the built-in `NT VIRTUAL MACHINE\Virtual Machines` group. To grant it the service logon right through Group Policy:

1. Add `NT VIRTUAL MACHINE\Virtual Machines` to **Log on as a service** in every Group Policy Object that defines that right for these devices.
2. Remove the group from **Deny log on as a service** if a policy lists it there.

Afterward, apply the change on a device with `gpupdate /force` or a restart.